Once the developer of a C# grant-writing assistant strips the obsolete type lines from the code, some initializers hold a single assignment and one holds nothing at all. Is there a shorter way to create these objects?

C# SDK v13 (Claude API version `2026-10-21`) offers one. Required properties with only one possible value are now constants that the constructor fills in. A class left with exactly one required property gains a constructor that takes that property, and a class left with no required property is created with empty parentheses. These two beta classes show each case:

```csharp
// One required property left: both forms work
new BetaManagedAgentsTextBlock { Text = "Hello Claude!" };
new BetaManagedAgentsTextBlock("Hello Claude!");

// None left
new BetaManagedAgentsAlwaysAllowPolicy();
```

The JSON sent to the API is the same as under v12.